`kubernetes/server/chart` is the Helm chart for the server in self-hosted Claude Managed Agents. During a database restore on Kubernetes, you deploy this chart alone, from the top directory of the old release's archive, so that the server starts without its sandboxes:

```bash
helm upgrade cma-server kubernetes/server/chart --namespace cma-server -f cma-server-values.yaml --wait
```

Autoscaling is an exception. When the deployment uses it, the usual `helm upgrade` does not start servers that were stopped, and you start them with the two steps of the separate procedure for autoscaled servers.